A restore and a redeploy call for different retiring-key values when self-hosted Claude Managed Agents logs `sealed under a different encryption key`. A restore needs the encryption key that was on your server when you took the backup. A redeploy reuses the value from the new release, provided that one is set. Either value goes in `CMA_STORE__CREDENTIALS_ENCRYPTION_KEYS_RETIRING`. In both cases, your newest encryption key is what you assign to `CMA_STORE__CREDENTIALS_ENCRYPTION_KEY`.